**Scheduling the terms when one model has a later date**

Anthropic sometimes gives a Claude Platform vendor a later date for a specific model. This affects when a vendor whose end customers apply to Anthropic for zero data retention (ZDR) must separate traffic, meaning route approved end customers through a ZDR workspace and all others through a workspace with 30-day retention.

The order matters because of what the Platform Zero Data Retention terms do. The vendor's Legacy ZDR arrangement supplies ZDR, the terms extend it to the Covered Models they cover, and Anthropic's approval fixes which end customers may use it there. On acceptance, ZDR access to those models turns on in every workspace without 30-day retention, the Default Workspace included, so unapproved customers routed there would receive it.

| Vendor's situation | When to separate traffic |
|---|---|
| No model has a later date | Before accepting the terms |
| Uses only a model with a later date | By that date; the terms can be accepted first |
| Uses a later-date model and other covered models | The other models before accepting; the later-date model by its date |

A vendor that wants ZDR on the later-date model before its date arrives has to accept the terms. The later date postpones the separation deadline for that model alone.

One dependency doesn't block acceptance. Anthropic must approve the vendor's company for Enterprise Frontier Safeguards on this path, but the terms can be accepted while that approval is pending, and the vendor never has to set Enterprise Frontier Safeguards up.